Which provider does the PHP client talk to? That question settles how a refused Claude request gets sent to a fallback model. On Amazon Bedrock through `MantleClient`, or on Microsoft Foundry through `Foundry\Client`, the application's own code performs the retry. On other providers without server-side support, the Anthropic PHP SDK can repeat refused `->beta->messages` calls itself once `RefusalFallbackMiddleware` is configured on the client. Where the provider does support fallback on the server, use the beta `fallbacks` parameter, passed to `$client->beta->messages->create()` along with `betas: ['server-side-fallback-2026-07-01']`.